**A colleague claims that adding a clock to the prompt is basically the same as running `low` effort. True?**

No, the two land in different places. Anthropic measured a single Claude Opus 5.5 agent at `medium` effort with two additions, a sentence saying time matters and an elapsed-time clock like `[elapsed 252s]` on each request, against the same agent at `low` effort. The `medium` agent with the additions scored 9.2 points higher on DRACO (deep research), 2.5 higher on Humanity's Last Exam and 11.0 higher on an internal physics set. It was also slower: the typical task took longer than at `low` by a factor of 1.2 to 3.2. So `low` wins on speed, and `medium` with the sentence and clock wins on score.